**Q: Our Notion workspace is huge and honestly kind of a mess. Beyond plain keyword queries, does Tribe AI's Brand Voice plugin have any tricks for finding the guidelines that are really ours?**

Its discover-brand search strategies give three tips for this. The first is to search for the company name together with the word "brand", which is meant to surface company-specific guidelines. The second is to check for Notion databases titled "Brand Assets", "Marketing Resources" or "Content Library". The third is to look for pages tagged "brand", "marketing" or "style". These sit alongside the note that Notion AI Search also returns results from connected sources, so one search in Notion covers multiple platforms.